**Who holds the retained data for Claude Opus 5.6? We're comparing Claude Platform on AWS with Amazon Bedrock, and I figured both keep it in AWS.**

They differ. Claude Opus 5.6 is a Covered Model, a designation it shares with versions 5.2, 5.1, and 5 of Claude Fable and Claude Mythos. The 30-day data retention requirement for these models applies wherever they are offered, unless your organization qualifies to use them with zero data retention.

The platform determines who handles the data. On the Claude API, which for this purpose includes Claude Platform on AWS, Anthropic handles retained data. On Amazon Bedrock and on Google Cloud's Agent Platform, retained data stays within the cloud provider's environment. For those two platforms, follow each provider's own documentation for the enablement steps.